**Can I get the plugin owner's name from an archive event?**

*I'm building an internal dashboard on the Compliance API Activity Feed and want to show "Dana's plugin was downloaded." Which field has the name?*

None of them does. The event in question, `claude_plugin_archive_accessed`, can be recorded when a member-owned plugin's archive is downloaded through the Claude Enterprise Plugins API, and it carries IDs only. It identifies:

- the API key that made the request, as `api_actor`
- the plugin and its marketplace
- the version
- the member who owns the plugin

Your dashboard has to match those IDs to names itself. Plan for uneven volume too: every repeated download can add another event, and the feed may also record nothing for a download that succeeded.